Telling Claude for the fifth time that a project uses pnpm and not npm has a one-time fix in Claude Code. A file named `CLAUDE.md` can hold the repo's build commands, architecture, and conventions, and each later session in that repo begins from it without any action on your part. Claude writes the file itself after reading the project structure. The command that triggers this is `/init`, which needs to be run only once for each repository.